**`anthropic_beta` on Bedrock**

`anthropic_beta` is the request body field that holds beta values when the Anthropic Python SDK is used with Bedrock. The SDK's CLAUDE.md contributor guide says that Bedrock copies the `anthropic-beta` header into the body under this name. The two spellings differ by one character:

```
anthropic-beta   (header, with a hyphen)
anthropic_beta   (body field on Bedrock, with an underscore)
```